**I found the "deleted" entry in a memory's history, but size and hash are both empty. Where can I see how big the thing was before it was removed?**

Look one version earlier. In Claude API memory stores (beta), a version whose `operation` is `deleted` has `content`, `content_size_bytes` and `content_sha256` all set to `null`. The size and hash of the deleted content are on the preceding version, as long as that version is retained.

To find it, call List Memory Versions (`GET /v1/memory_stores/{memory_store_id}/memory_versions`) with `memory_id` set to the deleted memory's `mem_...` ID. Results run newest first, so the version written before the deletion appears after the `deleted` one in the list.